**Moving a Fable 5.2 call to use Opus 4.8 as its backup**

*Currently on `client.Messages.New` in Go. I want Claude Opus 4.8 to answer whenever Claude Fable 5.2 declines on policy grounds. What changes?*

Three things: switch to `client.Beta.Messages.New`, add the `anthropic.AnthropicBetaServerSideFallback2026_07_01` beta, and fill in `Fallbacks`.

```go
resp, err := client.Beta.Messages.New(ctx, anthropic.BetaMessageNewParams{
    Model:     "claude-fable-5-2",
    MaxTokens: 16000,
    Betas: []anthropic.AnthropicBeta{
        anthropic.AnthropicBetaServerSideFallback2026_07_01,
    },
    Fallbacks: anthropic.BetaFallbacksParamUnion{
        OfBetaFallbackArray: []anthropic.BetaFallbackParam{
            {Model: anthropic.ModelClaudeOpus4_8},
        },
    },
    Messages: []anthropic.BetaMessageParam{ /* ... */ },
})
```

A policy decline is then re-served by Opus 4.8 within that call. Check where you run before relying on it: server-side refusal fallbacks are documented only for the Claude API and Claude Models on Google Cloud (Anthropic managed).